An archiving job at an architecture firm stores conversation IDs and fetches them later. One fetch fails with status 404, type `not_found_error`:

```text
Chat conversation not found: 'claude_chat_01H5CWunD7RpVJ5bHa8RCkja'
```

In Anthropic's Compliance API, this means the ID matches no chat readable through the API. The chat might have been hard-deleted by an earlier Compliance API call, removed by the organization's retention policy, or it might belong to an organization that the calling key cannot read. A user's own deletion in claude.ai does not cause this error.

To narrow it down, the developer confirms the ID in the Activity Feed, the API's record of events, against a recent `claude_chat_created` or `claude_chat_viewed` activity. If the activity is recent and the read still fails, the chat is hard-deleted (by API call or retention expiry) or lies outside the key's scope.